The sandbox runtime (`@anthropic-ai/sandbox-runtime`, a beta research preview) confines writes by default, so Claude Code running through it needs write access to at least these locations: your project directory, the configuration paths `~/.claude` and `~/.claude.json`, and the directory where Claude Code writes runtime files. Unless you set `CLAUDE_CODE_TMPDIR`, the runtime-file directory is `/tmp/claude` on Linux and WSL2 and `/private/tmp` on macOS. The macOS path is the resolved one: `/tmp` is a symlink to `/private/tmp`, and Seatbelt checks the resolved path.